**I'm new to Claude Code and someone told me I just type /fast to switch on fast mode, even when it's running through Vertex AI. Is that really all the command is?**

That's the right command. In the Claude Code terminal, this turns fast mode on:

```
/fast
```

Anthropic's November 10, 2026 changelog entry showed exactly that, with a Claude Code terminal running Claude Fable 5.2 via Google Vertex AI. To use it on Google Cloud, you need Claude Code 2.1.322 or later, and the support covers Claude Fable 5.2 in the Global, US, and EU regions. If Google Cloud refuses fast mode, Claude Code falls back to standard speed.